A retired teacher named Dale wants to redo his kitchen without overspending. He has a folder of photos that he likes but no plan, and he would rather follow a short worked example than work out alone what to ask an AI.

Claude Academy has a use case for this called "Turn inspiration into design plans." It is listed as a personal task, done in Claude, that takes 15 minutes. Its purpose is to turn saved design inspirations into a personalized, cost-effective renovation plan with a balanced investment strategy. Dale uploads his photos to Claude, asks it to identify the style and research matching materials, and receives a spreadsheet for comparing options and deciding where his money should go.